Anthropic's grant-rfp-writer skill, part of the Small Business plugin, tells Claude to mirror the evaluators' language when drafting a grant or proposal response. If an evaluation criterion says "demonstrated experience with occupied-facility work," the response uses that same phrase. The skill's drafting reference explains that evaluators score against a sheet, often quickly. It says that making the match findable "is not a trick" and describes it as basic courtesy to the reader.